The `anthropic_access` event is the record that Anthropic's Access Transparency feature adds to an organization's Compliance API Activity Feed. One is added each time Anthropic personnel read that organization's retained Messages API or Claude Code content. The event gives three pieces of information about the read: when it took place, which department carried it out, and why.